Anthropic's ai-readiness skill, found in the private-equity plugin of the financial-services GitHub repository, labels each portfolio company Go or Wait after three gate questions on data, ownership and a 30-day pilot. Of these it says "Ownership is the real gate." The skill's view is that a quick win with no internal owner dies in 90 days. If no one on the company's management team wants the project, Claude is told to mark it Wait regardless of the dollar size.